**The life of a Cloud KMS key in an EFS project**

A Cloud KMS key is an optional part of Enterprise Frontier Safeguards (EFS), the beta offering on Google Cloud's Agent Platform that stores encrypted copies of covered prompts and responses in a project's Cloud Storage buckets. Following one key from start to finish shows which rules apply at each stage.

**Before the key is set.** The customer needs Anthropic's approval to set keys and buckets, and a Claude Console organization that no cloud provider manages. Ownership must be proven for the project that holds the key, and equally for every project that sends requests or holds a bucket. The setup guide from the Anthropic account team explains how.

**Setting it.** The call goes to the data controls API on the Claude API; Agent Platform is not where it is made. This beta API sets buckets as well, and EFS starts using a bucket only after the project is opted in as the guide describes.

**Changing the setting.** Suppose the team later replaces the key with a new one. Removing the setting or turning it off has the same consequence: Anthropic continues to need the old key for data already stored, so it must remain working in Google Cloud with its granted access unchanged.

**Retirement.** The old key shows up in the project's data controls under `retired_keys` only after EFS stops using it for new data, which may be later than the change itself. Java and PHP code sees `retiredKeys`; C# and Go code sees `RetiredKeys`.

**End of the obligation.** The listing includes an `expires_at` time (`expiresAt` in Java and PHP, `ExpiresAt` in C# and Go). The team retrieves the data controls, reads that time, and keeps the key until then.